Cowork can save pages on a member's computer, and these pages are called Live Artifacts. Whether members may use and share them is set by the admin setting "Live Artifacts in Cowork", which the Compliance API's effective organization settings report as `cowork_live_artifacts_enabled`. For monitoring, the same list of enforced settings shows whether Cowork has an OpenTelemetry endpoint set, under the name `cowork_otlp_export_configured`.